"Which one won, and what did it cost?" is all the manager of a heating-repair company wants to know about five revisions of a quote-drafting tool on the Claude API. The developer's notes scatter the answer across several files.

A hillclimb results page beyond `report.html` on Claude Platform answers this at the start of its results with a table of variants, the versions tried across the rounds of change and scoring. Each variant has one row containing:

- its change in one line
- its held-out score, from the reserved test cases, with the interval
- its train score
- the guardrail and cost columns of the hillclimb status table

The best variant is marked, so the manager can spot the winner and read its cost in the same row. The per-case table comes afterwards.